The dateless ID `claude-sonnet-4-5` refers to the same model as `claude-sonnet-4-5-20250929`, and `claude-opus-4-5` refers to the same model as `claude-opus-4-5-20251101`. Anthropic's retirement notices for the Claude API therefore included both forms. The notice of September 30, 2026 applied to the two Claude Sonnet 4.5 IDs, which were retired on November 30, 2026. The notice of November 23, 2026 applied to the two Claude Opus 4.5 IDs and set January 22, 2027 as the retirement date. Changing to the shorter ID offered no way around either retirement.